**Refund tool called while the approval request was still open**

*Our Claude API agent requested a manager's approval through an async tool, then called the refund tool before any answer came. Is that a bug on my side?*

It follows from how async tools work. An async call's result can arrive much later in the conversation, and Claude keeps working while that call runs. It can therefore call a risky tool, such as a refund, payment or deploy, before the approval or check that the step depends on has passed.

Build for that ordering. The code behind your refund tool should consult your own approval records each time it runs and refuse the call until they show a pass. That way an early call pays nothing, whatever Claude concluded from the conversation.